**Send Events (Anthropic beta API)**

Send Events sends events to a session in Anthropic's beta API. Unless the request holds only `user.interrupt` events, it tries to start the session's sandbox if none is running. In a session that has an `s3_mount` or `s3_object` resource, the request does not wait for the sandbox and still succeeds if the sandbox does not start. Messages the session accepted are kept, so they should not be sent again.

```
POST /anthropic/v1/sessions/{session_id}/events
```